A farm-supply retailer permanently removed the agent behind its Monday stock report. The admin panel, which is updated by notifications, still lists the Monday job as live, and the developer thinks a message was lost.

The timing of the `deployment.archived` webhook in Claude Managed Agents (beta, on the Claude API and Claude Platform on AWS) depends on what happened to the agent. The event fires when a deployment is archived directly or because its agent was archived. Deleting the agent works differently. A scheduled deployment is archived at its next scheduled run, so the Monday job's event is due then. A deployment without a schedule is not archived automatically at all, so no event arrives unless someone archives it directly. To react at the moment of removal, the panel can also subscribe to `agent.deleted`.